The Claude Enterprise Analytics API exposes usage of Claude for M365 (Claude for Excel, PowerPoint, Word, and Outlook) as aggregates at three levels: per user, per surface, and per organization. An administrator pulls these aggregates into the company's own BI or reporting pipeline. They apply to deployments in which users sign in with their Claude accounts directly, and not to deployments that reach Claude through a third-party platform such as Microsoft Foundry or an LLM gateway.